**Q: Since the client sends "While that runs, draft the release note." right after starting the deploy, the draft has to arrive before the deploy result, correct? This is the Claude Managed Agents async tools tutorial in Python.**

No. Sending the request early doesn't fix the order of what comes back. The deploy in that program is a stand-in function, `run_deploy`, whose only delay is this line:

```python
time.sleep(2)
```

It runs on a background thread, and the client sends its result as soon as it returns. Two seconds is short enough that the stand-in can complete before the agent (`claude-opus-5-6` in the tutorial) has written the draft. Async tools, in the Managed Agents beta, let you message the agent while a tool runs. To give the draft room to land first, lengthen the sleep to 60 seconds and use a new session.